**I'm new to Minecraft and joined the Agent Battle workshop. What kind of pickaxe does the bot need before it can actually collect diamonds?**

It needs an `iron_pickaxe`. The `mining` skill in Agent Battle, Anthropic's Claude Managed Agents workshop demo where an agent steers a Minecraft bot, states that an `iron_pickaxe` is required. According to the skill, diamond ore mined with a `stone_pickaxe` or anything weaker drops nothing, so breaking the block with such a tool yields no diamond. The skill also says a `diamond_pickaxe` is not required, which means iron is enough for the job.